**An unfinished policy request blocking Claude Code cloud sessions**

While the request for your organization's cloud-session policy is still outstanding, Claude Code has no policy loaded and says so. The remedy is to confirm that the network connection works and then retry, with a restart of Claude Code beforehand when you are working inside a session. From the shell, the wording that signals this state is `Couldn't verify your organization's policy for cloud sessions. Check your network connection and try again.`